**`message` in an MCP elicitation URL request (Managed Agents on Amazon Bedrock, beta)**

`message` is plain text from the MCP server, up to 10,000 characters, on an `agent.mcp_elicitation` request of `type: "url"`. It is empty when the server gave none. The service removes the link from it: any word containing the link's host becomes `[link removed]`, and if another word holds a part of the link that can be secret, the entire text becomes `[link removed]`. Render it as plain text and never make an address in it clickable.